**Q: I figured replies drafted by the speed-to-lead skill would carry a note that they're automated, plus a friendly compliment to warm the lead up. Do they?**

A: The skill rules out both. In Anthropic's Small Business plugin, speed-to-lead tells Claude to write replies to leads plainly, as the business owner. It says to include no automation disclaimer, and it claims that a line like "This is an automated response" undoes the whole benefit.

Invented familiarity is also off limits. A reply should reference only what the prospect actually wrote. The skill's example of the mistake is "I saw you're doing great work" when nobody looked, which it calls a tell.